**How do I find out if my tool rules still match reality?**

*They passed unit tests six months ago. I have no idea about today.*

Compare them with what your organization really sends. Have your Inference hooks AI security server (the endpoint that returns verdicts for a Claude Enterprise organization) record the `tool_name` and `tool_info` of each `tool_use` block in tool call frames, then go through that log on a regular schedule. Those values can differ across Claude products and conversations and can change, so a single review goes stale. A Python sketch:

```python
import logging

def log_tools(frame):
    if frame["type"] == "tool_call":
        for block in frame["messages"][-1]["content"]:
            if block["type"] == "tool_use":
                logging.info("%s %s", block["tool_name"], block["tool_info"])
```